Claude Managed Agents is managed agent infrastructure that runs agent sessions in managed cloud sandboxes, and a developer's code reaches it through the Claude API. It is one of two things that the API opens up. The other is direct model access, in which code sends messages straight to Claude models. Both are served by the same RESTful API at `https://api.anthropic.com`. The Agents, Sessions and Environments APIs, which cover the agent side, are in beta.